**Q: What does `/ip-legal:takedown --counter` check before it starts drafting?**

Counter mode of the takedown skill, in Anthropic's claude-for-legal ip-legal plugin, has Claude confirm four predicates before writing a DMCA counter-notice. First, the content was taken down in response to a §512 notice, not through a terms-of-service action by the host. Second, you have a good-faith belief that the material was removed by mistake or misidentification. Third, you are prepared to consent to federal court jurisdiction in the original sender's district, or to designate a district if you are outside the US. Fourth, the decision was made deliberately, "not in reaction, not without attorney input." Drafting under §512(g)(3) comes after this check.